The IP allowlist (beta) of a Claude organization is a list of IP ranges that an organization admin or owner sets up in settings. One list covers the entire organization. Whenever a covered request arrives, Anthropic compares its public IP address with the list and denies the request if that address isn't allowed. The list can also be changed from the organization's own systems through the Admin API.